An organization with several workspaces finds that recording of Anthropic personnel's data access, the feature named Access Transparency, is activated workspace by workspace. When the same organization wants to manage its own encryption keys, AWS KMS is the service it uses. Both points describe Claude Platform on AWS when it is set up with Enterprise Frontier Safeguards (EFS), Anthropic's beta Zero Data Retention offering.